The manual fix for the Claude API's 400 error "The block is bound to a different conversation" removes more than one block. It has four steps:

1. Strip the thinking block that the error names.
2. Strip every `thinking` and `redacted_thinking` block that follows it, both within that message and in all later messages.
3. Retry the request.
4. Keep the stripped blocks out of subsequent requests.

Stopping after the first step leaves the fix incomplete.